Booking a flight, a hotel and a tour with a single payment, and then changing those bookings after plans shift, is the job that one Claude marketplace plugin says it handles from Claude. That plugin is AUTONOMAD, a travel plugin. Both claims, the one payment for flights, hotels and tours and the later changes, come from AUTONOMAD's own marketplace listing.